`prefix_binding_mismatch` entries are what to look for when testing code that assembles its own Messages API `messages` array against `claude-mythos-5-2`. Editing earlier turns invalidates the thinking blocks of Claude Mythos 5.2, and the test for such edits surfaces these entries. Fix every one of them as part of the migration from `claude-mythos-5`. From then on, keep the conversation history append-only, meaning new turns are added while earlier content stays as it was. An append-only history also keeps the prompt cache warm.